**Q: Zoom Phone call pickup groups: which scopes for create, get, update, delete?**

All four operations on the group itself use the `call_pickup_group` resource, according to the granular OAuth scopes reference in the partner-built Zoom plugin (anthropics/knowledge-work-plugins). Only the action changes:

| Endpoint | Scope |
|---|---|
| Add a group call pickup object | `phone:write:call_pickup_group` |
| Get call pickup group by ID | `phone:read:call_pickup_group` |
| Update the group call pickup information | `phone:update:call_pickup_group` |
| Delete group call pickup objects | `phone:delete:call_pickup_group` |

Each scope carries an `:admin` or `:master` suffix, so the full names look like `phone:write:call_pickup_group:admin` or `phone:delete:call_pickup_group:master`. Creating a group uses the `write` action, while changing an existing one uses `update`.